# Runbook card: new connect token on a Docker Compose host (Claude Enterprise MCP tunnels)

Use this card when an Owner has issued a new connect token for the tunnel and the old token is still active.

**Before you type anything**

- Open one shell in the install's deployment directory and stay in it for the whole switch.
- Confirm that the tunnel is below its tunnel client limit, because a second client runs alongside the first for a short time.
- Confirm that the secrets manager has the old token. Step 1 overwrites the stored copy, and the old token has to remain in the secrets manager until it is revoked.

**1. Write the token to `data/connect-token`**

```bash
(
  sudo -v && printf 'Connect token: ' && read -rs TOKEN; echo
  [ -n "$TOKEN" ] && printf %s "$TOKEN" |
    sudo install -m 0400 -o 65532 -g 65532 /dev/stdin data/connect-token &&
    sudo ls -l data/connect-token
)
```

Expect a listing with the current time and a size greater than zero.

**2. Add a second tunnel client, which reads the new token**

```bash
OLD=$(docker compose ps -aq tunnel-client)
docker compose up -d --no-deps --no-recreate --scale tunnel-client=2 tunnel-client
NEW=$(docker compose ps -aq tunnel-client | grep -v "$OLD")
```

**3. Retire the first client**

```bash
sleep 5; docker logs "${NEW:?}" 2>&1 | grep "at capacity" ||
  { docker logs "$NEW" 2>&1 | grep "relay authenticated" && docker stop "$OLD" && docker rm "$OLD"; }
```

When `relay authenticated` prints, the new client has authenticated and the command goes on to stop and remove the old container. When nothing prints, repeat step 3 one time. A second empty result, or `at capacity`, means that you remove the second tunnel client.